An engineer reading through a ticketing demo notices that the number of available seats is lower than capacity minus sales, and she wants to know where the rest went. The answer is in `TicketingEngine`, defined in `api/ticketing.py` of the entertainment example in the anthropics/commerce-agents repository. The storefront backend and the merchant backend share this one engine. Its `remaining()` is capacity less three things: tickets sold, tickets held and tickets offered. Held tickets do not stay held indefinitely, because holds expire after `HOLD_TTL_S`. Offered tickets come from returns, which become waitlist offers. The engine also keeps transfers cancellable. It charges nothing, so she will find no payment step there to explain the gap; the held and offered tickets account for it.